Reviewing a teammate's pull request, an engineer on a warehouse-robot status bot notices gaps. The freshly imported vault credentials have no secret values, and their address fields are empty. She suspects that the import command was run incorrectly.

The gaps are expected with the Anthropic Terraform provider, and there are two separate causes. Secrets can't be imported, so they must be supplied through the credential's write-only arguments, whose names end in `_wo`. URLs are sensitive, so the generated configuration leaves `mcp_server_url` and `token_endpoint` as `null`.

The teammate had produced the file with:

```bash
terraform plan -generate-config-out=generated.tf
```

What remains is to fill in the `_wo` arguments and the URL arguments in `generated.tf`, run `terraform plan` to check the outcome, and run `terraform apply` to complete the import.